**Can a Claude agent change course halfway through a task when a tool returns something unexpected?**

Yes, through interleaved thinking, which is thinking that happens between tool calls. Once a tool returns, Claude can reason about the result before it makes the next call or gives its answer. The agent then adjusts its plan to what it finds instead of following the plan it started with.

Take Claude Opus 5.6 checking inventory. If a product record shows weekly sales climbing, the model can stop and think about that trend before it looks up the supplier. On the Messages API, interleaved thinking is on by default as part of adaptive thinking. Claude Opus 4.5 and Claude Haiku 4.5 are exceptions, because they interleave only with the deprecated extended thinking and a beta.